An agency builds document assistants for two clients, one running on AWS and the other on Google Cloud. Files occasionally go missing during development, and the lead developer wants a log of file requests in each environment.

On these platforms, Files API requests are audited through the cloud provider's logs, which must be turned on. For Claude Platform on AWS, she enables AWS CloudTrail data events. For Claude Models on Google Cloud (Anthropic managed), she enables Data Access logs in Cloud Audit Logs.

The Google Cloud setup has a gap: those logs can miss actions taken in the Claude Console. If a teammate deletes a file by hand there, the record may be absent from Cloud Audit Logs. To cover such actions, she turns on the Compliance API and reads its Activity Feed, which records uploads, content downloads, and deletions.